**Is the advisor's `max_tokens` just a hard cutoff?**

*Before I set a tight output limit on the advisor tool in the Claude API: is it purely a chop at N tokens, or is there more to it?*

There is more. With `max_tokens` on the advisor tool definition (beta), the server emits a remaining-tokens budget block in the advisor's prompt. The advisor, the higher-intelligence model named in the tool's `model` field, is thereby told its budget so that it self-shapes its output toward the cap.

```json
{"type": "advisor_20260301", "name": "advisor", "model": "claude-opus-5-5", "max_tokens": 800}
```

The limit still holds, and it covers thinking plus text in each call. If the advisor reaches it, the result block carries `stop_reason: "max_tokens"`, and a truncation note is appended to the advice shown to the executor model that runs the request.